**Q: Don't I need a separate prompt template per worker to get really different styles?**

No. The Claude Cookbook orchestrator-workers tutorial (Python, December 19, 2024) uses one template for all of its worker LLMs:

```python
WORKER_PROMPT = """
Generate content based on:
Task: {original_task}
Style: {task_type}
Guidelines: {task_description}
Return your response in this format:
<response>
Your content here, maintaining the specified style and fully addressing requirements.
</response>
"""
```

In the sample run, `{original_task}` was the same water bottle request for all three workers. Only `{task_type}` and `{task_description}` changed, both filled from the plan written by the orchestrator, the LLM that decides the subtasks. That alone produced large differences in format, length and tone: a long structured spec sheet, a short emotional narrative and a benefits pitch divided into sections.